A freelance front-end developer notices that the interfaces he gets from automated coding tools all look alike, and a client has complained that one mockup seemed machine-made. He wants to see how a spec can rule that look out in writing.

The Canopy build plan, `prompts/canopy/BUILD_PLAN.md` in Anthropic's archived riv2025-long-horizon-coding-agent-demo repository, names what to stay away from. Its design references for the Canopy project management app end with this line to the coding agent:

```
- Avoiding: purple gradients, generic rounded everything, "AI app" look
```

The three items are purple gradients, "generic rounded everything", and an "AI app" look. The plan's overview sets the matching goal: the interface should feel professional and polished, with a distinctive forest-inspired color palette that avoids typical AI-generated aesthetics.